Order matters when moving an existing Owner in a Claude Enterprise organization onto custom roles. Switching that person to "Custom" takes away the access the built-in Owner role gave them, so they should already be in the right group before the switch. Organizations whose roles arrive through directory sync with group mappings should point the person's identity provider group at "Custom," not at Owner. Both conditions, a "Custom" role and membership in a group assigned to the role, are required for the beta Owner access permission to take effect.